**Planning estimate: Google-side work per platform for Claude API federation**

A team that plans Workload Identity Federation (WIF), in which a workload's identity token is exchanged for a short-lived Claude API access token, can size the Google Cloud work by where the code runs.

| Platform | Google-side work | Token issuer |
|---|---|---|
| Cloud Run, Cloud Functions, App Engine, Compute Engine (GCE) | Attach a dedicated service account | `https://accounts.google.com` |
| Google Kubernetes Engine (GKE), bound to a Google service account | Enable GKE Workload Identity and annotate the Kubernetes `ServiceAccount` | `https://accounts.google.com` |
| GKE, no binding | Use a projected `serviceAccountToken` volume | `https://container.googleapis.com/v1/projects/PROJECT/locations/REGION/clusters/CLUSTER` |

The first row is the smallest job, since Google starts issuing identity tokens automatically once an account is attached. On Cloud Run it is one flag:

```bash
gcloud run deploy my-service \
  --service-account inference-worker@my-project.iam.gserviceaccount.com
```

The second row adds `iam.gke.io/gcp-service-account` under `metadata.annotations` of the `apiVersion: v1` `ServiceAccount`, with the Google service account's email as the value. After that, the GKE metadata server supplies tokens with the same issuer, `email` claim and fetch URL as in row one, and Anthropic is configured the same way.

The third row relies on the cluster's own OpenID Connect (OIDC) issuer, which is specific to that cluster. Plan it with the WIF with Kubernetes pattern.

For rows one and two, settle the audience early. The workload should request its Google identity token with the `audience` that is registered on the Anthropic side, such as `https://api.anthropic.com`, and the decoded token reports it as `aud`.